**Our agent uses MCP tools. How do I stop my refusal retry logic from triggering the same tool calls twice?**

Inspect the refused response before you queue a retry that has no token. With fallback credit (Claude Platform beta, header `fallback-credit-2026-07-01`), the refusal's credit token accompanies your retries on another model, and a retry without it would run server tools a second time. Blocks of type `server_tool_use` or `mcp_tool_use` show that such tools ran. In Python, where `attempts` holds `(messages, token)` pairs:

```python
types = {block.type for block in response.content}
if types.isdisjoint({"server_tool_use", "mcp_tool_use"}):
    attempts.append((messages, None))
```

If either block type is present and the retries with the token are rejected, the 400 error reaches your code. Your application can then show the cost or ask before running the tools again.